Netomi does not run a frontier model on every page view, and Founder and CEO Puneet Mehta's reason is that such models' latency and economics weren't designed for continuous reasoning at the speed and scale of the web. He said Netomi was bringing ADX, its Agentic Digital Experience, to one of the largest banks in the world, whose website alone receives more than 10 billion visits a year. Netomi optimized when and how a frontier model reasons, he said, so that it isn't working through the bank's entire business context every time something changes.